# Choosing a route to a Java MCP server: Spring AI starter or manual SDK

The Model Context Protocol (MCP) is an open standard through which a server offers tools, resources and prompts to clients such as Claude for Desktop. A Java developer should answer four questions before writing one.

**Should Spring do the wiring?** The Java weather server quickstart is a demo built on Spring AI MCP auto-configuration and boot starters, specifically the Spring AI MCP Server Boot Starter. If you would rather construct a sync or async MCP server by hand, use the MCP Java SDK server documentation at https://java.sdk.modelcontextprotocol.io/.

**Does your toolchain qualify?** The Spring AI route needs Java 17 or higher and Spring Boot 4.1.x or higher. You generate the initial project with the Spring Initializer at https://start.spring.io/.

**Which clients have to connect?** The Spring AI weather server speaks MCP protocol version 2025-11-25, the version supported by the latest stable release of the Java SDK. A client that also supports 2025-11-25 can connect. A client that supports nothing but protocol version 2026-07-28 cannot, so check each intended client's versions before committing.

**Is the server STDIO-based or HTTP-based?** The answer decides where logs may go. An HTTP-based Java server can log to standard output, since that output does not interfere with HTTP responses. The prohibition on stdout is specific to STDIO-based servers, the kind the Spring AI weather demo is, where stray output corrupts the JSON-RPC messages.